A developer feeds Claude's analysis reports into a script that reads them by heading, and any change in layout breaks it. For strict requirements such as API responses or data formats, the output-patterns.md reference of the skill-creator skill (financial-analysis plugin, anthropics/financial-services repository) recommends a strict template. Its sample leaves no room for deviation and states what each section must hold:

```markdown
ALWAYS use this exact template structure:

# [Analysis Title]

## Executive summary
[One-paragraph overview of key findings]

## Key findings
- Finding 1 with supporting data
- Finding 2 with supporting data
- Finding 3 with supporting data

## Recommendations
1. Specific actionable recommendation
2. Specific actionable recommendation
```

The summary is fixed at one paragraph, findings are bullets backed by data, and recommendations are numbered and actionable. She can place a template worded this way in her skill.